**Q: If one person on our Claude Team plan burns through all their usage by Tuesday, does that lock the rest of us out?**

It doesn't. Usage limits on the Claude Team plan belong to each member individually; there is no shared pool for the team as a whole. Every member has their own set of limits tied to their seat. When a colleague reaches the usage included with their seat, your limits are untouched, and you and everyone else can carry on using Claude as usual. Only the person who hit their included limit is affected by it.